`"local"` and `"user"` are two values of the Claude Agent SDK's `settingSources` option (`setting_sources` in Python), and each one brings in its own instruction files. Including `"local"` loads `<cwd>/CLAUDE.local.md` along with any `CLAUDE.local.md` in parent directories, where `<cwd>` is the agent's working directory. Including `"user"` loads `~/.claude/CLAUDE.md` and the user rules in `~/.claude/rules/*.md`.

```python
from claude_agent_sdk import ClaudeAgentOptions

options = ClaudeAgentOptions(setting_sources=["user", "local"])
```